**Q: How do I see outstanding policy gaps in the Regulatory Legal plugin, and how do I clear one?**

Use the `gaps` skill, the open gaps tracker in the Regulatory Legal plugin for Claude. It shows what has been flagged and not yet closed, and its command is:

```
/regulatory-legal:gaps
```

The skill is also meant for plain requests such as "what gaps are open", "gap tracker" or "remediation status". There are two ways to act on an entry. To close a gap, use `--close GAP-ID`, where GAP-ID stands for the gap's identifier. To risk-accept a gap, use the `--accept` flag.